An environment template copied from another project has one blank line left: `ANTHROPIC_SERVICE_ACCOUNT_ID=`. The developer, who is connecting a dance studio's class-signup MCP server to Claude, does not know the value and hesitates to provision the tunnel without it.

The line can be deleted. The setup component of MCP tunnels on Claude Platform (research preview), the `setup` binary in the `mcp-proxy` image, authenticates through Workload Identity Federation and derives the service account from the federation rule. It does not require `ANTHROPIC_SERVICE_ACCOUNT_ID` separately.

What `setup init` does read looks like this:

```bash
ANTHROPIC_FEDERATION_RULE_ID=...
ANTHROPIC_ORGANIZATION_ID=...
ANTHROPIC_IDENTITY_TOKEN_FILE=...
```

`ANTHROPIC_WORKSPACE_ID` may be added and is optional. `ANTHROPIC_IDENTITY_TOKEN` can replace `ANTHROPIC_IDENTITY_TOKEN_FILE`, but exactly one of that pair must be set.